# Certificate errors in Claude Code's gateway sign-in

Claude Code (early access in Claude for Government) signs users in through the agency's gateway over TLS. The first time a user connects from a device, it shows part of the gateway certificate's fingerprint and asks the user to trust it. Networks that inspect TLS present their own certificate for the gateway's host, which explains several of the four certificate errors described here.

The first concerns trust in the issuer. A sign-in that ends with `Could not verify the gateway's TLS certificate` means Claude Code does not trust whoever issued the certificate, such as your TLS inspection. The issuer's root certificate belongs in the device's certificate store, or in a bundle named by `NODE_EXTRA_CA_CERTS` in the managed settings. Do not put it where the error message suggests. Restart Claude Code afterward.

The second is a change between visits. `TLS certificate changed since you connected`, with a request to run `/login`, follows a renewal of the gateway certificate or a different certificate from the inspection. The administrator confirms the new fingerprint with the Anthropic representative or the inspection team and sends it to users. They run `/login` at the Claude Code prompt, accept the fingerprint, and sign in again.

The third is a change within a single attempt. `The gateway's TLS certificate changed during sign-in` indicates that the inspection presented another certificate later in the same sign-in. Every inspecting appliance must present one certificate for the gateway's host on every connection, after which the user retries.

The fourth is a version problem. `Login Error: Hostname/IP does not match certificate's altnames` is likely when the proxy's address begins with `https://` and Claude Code is older than 2.1.307. Updating Claude Code and signing in again is the remedy.